**Does "Start fresh" just hide my old Claude chats so I can get them back later?**

No. In a voluntary migration from a personal Claude account to a Team or Enterprise organization, "Start fresh" moves nothing into the organization. Your personal account closes, its data will be deleted per Anthropic's data retention practices, and the choice can't be undone.

You can usually download a copy of your data on the step that follows. That copy leaves out the original files you uploaded, so it isn't a complete backup. If you want your chats available inside the organization's workspace, the option for that is "Bring what you can."